A freelance web developer is writing her first `~/.srt-settings.json` for Anthropic Sandbox Runtime (srt), the tool that enforces filesystem and network restrictions on a process at the OS level. She wants to hide her SSH keys and let a build script write into her source folder, and she wonders whether every location has to be spelled out in full.

It does not. On all platforms, srt's filesystem configuration accepts absolute paths such as `/home/user/.ssh` and paths relative to the current working directory such as `./src`. A `~` expands to the user's home directory.

```json
{
  "filesystem": {
    "denyRead": ["~/.ssh"],
    "allowWrite": ["./src"]
  }
}
```

Because `./src` is relative to the current working directory, it names the `src` folder of the directory she is working in.